**Q: I teach fourth grade, and wordy problems hide what my students know about the math. Does Claude's check-for-understanding skill limit sentence length?**

It does. The checklist in Anthropic's `k12-check-for-understanding` skill requires every student-facing sentence to sit inside its grade band. For K–2 the band is about 8 words. For grades 3–5, which includes your class, it is about 12 words with at most one subordinate clause. For grades 6–8 it is about 15 words. The count is taken on the written stems and choices, meaning the question text and answer options as they actually appear in the check.